Claude Code, Level 2 is an Anthropic workshop that works at a larger scale than Claude Code, Level 1. In Level 1, a participant takes one ticket to a reviewed pull request. In Level 2, the participant hands Claude Code a whole project of their own. Claude Code experts are on the Level 2 call, where they answer questions and unblock participants.